`search` is a skill, and `/search` a command, in the AppFollow AI Toolkit plugin from the Claude marketplace. They look up an app on the App Store or Google Play via the AppFollow MCP (Model Context Protocol) and start tracking it in AppFollow. After that, they hand structured app references to the plugin's `feedback-analysis` and `keyword-tracking` skills.